**When a short answer costs as much as a long prompt**

A 10,000-token prompt to `claude-opus-5-6` costs $0.04 at $4.00 per 1M input tokens. A reply of only 2,000 tokens also costs $0.04, at $20.00 per 1M output tokens. The same balance point, a reply one fifth the length of the prompt, appears on `claude-sonnet-5-6` ($2.00 in, $10.00 out) and `claude-haiku-5-5` ($0.10 in, $0.50 out). The cause is the output-to-input price ratio of 5:1 that these Claude API models share.